**Decision guide: does the GoVola plugin match a travel task?**

Someone browsing the Claude marketplace on claude.com can check GoVola, a flight search plugin that can be added to Claude, against the questions below. Each answer rests on what GoVola's marketplace listing says.

*Is the task finding a flight?* That is the plugin's stated purpose. The only tool on the listing is named `search_flights`, and the description says that GoVola "helps you find flight offers without the usual hassle."

*Does the traveler want to look beyond one carrier?* According to the listing, routes and prices can be searched and compared across airlines. The alternatives it surfaces include multi-airline combos, which are trips put together from more than one airline.

*Are both schedule and cost in play?* The listing frames the comparison around these two factors, saying that the user can "pick the best fit for your time and budget."

*Is the traveler worried that the fare will fall later?* GoVola's listing says that users can get refunded if the ticket price drops, and it specifies that this applies even after they book. The refund depends on the price dropping, and the claim is the listing's own.

*Does the task call for a different tool?* The listing names one tool only, `search_flights`, so a person who needs another capability will not find a second tool shown for GoVola.